The `organization_id` query parameter of List Connector Request Requesters lets a `read:compliance_org_data` or `read:org_audit` key, created for all of a parent organization's linked organizations, read a child organization instead of the one the key was created in. It accepts the child's UUID or its `org_`-prefixed ID; any other form returns 400. An organization that is not a child of the key's parent, or where the Connectors API is unavailable, returns 404. This Claude API endpoint is in the beta Connectors API, limited to Claude Enterprise organizations without HIPAA readiness enabled.